A first-year associate has been handed a new patent dispute and one afternoon to brief a partner. She must find the case, the patent at issue and any reexamination of it, and learn who is on the other side and which judge has the matter.

With the firm's Ex Parte Enterprise account, the Ex Parte connector covers each of these in Claude. Users can find U.S. patent-litigation cases, patents and reexaminations. They can explore parties, attorneys, law firms and judges. They can also inspect case dockets, the court's running record of a case. She can begin with the case and the patent, move to the opposing party and its counsel, look up the judge, and finish with the docket. MCP must be enabled for the account, and record permissions and document availability apply.